**Do I need a different role to get past a data setting?**

*Q: Our Console organization already has HIPAA readiness on, and I can't submit our connector for sign-up from your connector. I figure I'm missing a permission. Who should I ask for it?*

Ask Anthropic support about the submission. This block comes from the organization's data setting: when a Claude Console organization has one such as HIPAA readiness, zero data retention or a customer-managed encryption key, connectors can't be submitted in the Console, and support is the route to take.

Roles are a separate requirement. Requesting review normally takes one Claude account with the Console Admin role and a claude.ai role that manages the listing. Sign-up from your connector, which shows **Continue with Claude** when people add your connector, is in beta.